# Reference Card: Who Fills In Each JWT-SVID Claim for the Claude API

Anthropic's Workload Identity Federation (WIF) accepts JWT-SVIDs, the signed JSON Web Tokens that carry a SPIFFE workload identity. This card sorts the four key claims by where each one comes from.

| Claim | Why it is present | With SPIRE | With another SPIFFE issuer |
|---|---|---|---|
| `sub` | The JWT-SVID spec defines it | The workload's SPIFFE ID | Same |
| `aud` | The SPIFFE Workload API makes the caller supply it at fetch time | Request `https://api.anthropic.com` | Same |
| `iss` | Anthropic requires it; the spec does not | SPIRE Server's `jwt_issuer` setting | Configure the product to populate it |
| `iat` | Anthropic requires it; the spec does not | Set automatically | Configure the product to populate it |

**Reading the table.** The top two rows come from SPIFFE itself and hold across implementations. The bottom two rows are Anthropic's additions, so conformance to the JWT-SVID spec alone does not guarantee them.

**Audience rule.** The value never varies: `https://api.anthropic.com`. Use it in spiffe-helper's `jwt_audience`, in the Workload API `FetchJWTSVID` call, and in the `audience` matcher of the Anthropic federation rule.

**If the issuer is not SPIRE.** SPIRE-specific setup instructions don't apply. Two jobs follow the vendor's own documentation: setting up the OIDC discovery endpoint and retrieving JWT-SVIDs. After `iss` and `iat` are populated, the rest is common ground. Configuring Anthropic, acquiring and using the token, and scoping the federation rule work the same way as they do for SPIRE.